**Questions and answers on PTC, arithmetic and dependent calls**

*What is PTC?*
Programmatic Tool Calling (PTC) is the Claude API capability that has Claude call tools from code running in the code execution environment.

*Who adds up the numbers?*
Python does. Claude hands arithmetic and aggregation to the code it writes, so the model is not left tracking and summing a long list of records mentally. That is what claude-sonnet-4-6 did in the Claude Cookbook's team expense tutorial, published November 24, 2025.

*What does that delegation achieve?*
It has three effects. The load on the model drops, the calculations are precise, and irrelevant metadata, receipt URLs and merchant locations among it, never enters the model's context.

*How did the sums connect to later tool calls in that tutorial?*
The mock tool `get_custom_budget(user_id)` can be called only once the expense analysis has shown who spent more than the standard $5,000 budget. Traditional tool calling reaches that point through repeated round trips. It retrieves the team members, retrieves expenses for every person, works out who is over, and then queries custom budgets individually. Under PTC, code orchestrates that same workflow.

*Where else does the approach apply?*
Suggested adaptations include database query result aggregation with follow-up queries, batch API operations whose conditional logic rests on initial results, and financial data analysis and reporting with sequential lookups. Two more are large file processing with metadata, which covers CSV, JSON and XML parsing, and multi-entity health checks that depend on what an initial scan found.